`org_model_router_updated` is a compliance activity in the Claude Compliance API feed at `GET /v1/compliance/activities`. It records that an administrator turned the model router for unified Chat and Cowork on or off for an organization or a role. Its boolean `enabled` field says whether the model router is now turned on for that organization or role. One exception matters when reading it: `enabled` is false when `enabled_for_admins` or `enabled_for_owners` shows the router selected for a built-in role.